The 100,000-token threshold on Claude Haiku 5.5 separates the model's lower prices from its higher ones, and the Claude API checks it for each request individually. A request whose prompt exceeds 100,000 input tokens, counting cache reads and cache writes, pays the higher prices. Requests sent before it are unaffected and keep the prices at which they were originally billed.